"Do I have to rewrite my guidelines as code, and what happens to a rule the software can't check?" A brand policy writer asked this when an engineer proposed automating ad review.

The content moderation example in Anthropic's claude-cookbooks repository starts from ordinary writing. Its sample ad creative policy, for the made-up Northwind Media Network, is deliberately written "the way a policy team actually writes: prose, for humans." The translation is the job of a compiler, the step that converts the policy into rules. It turns each numbered clause into one or more machine-checkable rules over the extraction schema, the set of available fields that rules can test.

The policy's opening note also covers her second question. When a clause can't be reduced to the available fields, the compiler's job is to say so explicitly. In this design the writer keeps her prose, and clauses that can't be checked get named.